# Decision guide: bundle an MCP App's assets or configure CSP?

MCP Apps add interactive interfaces to Model Context Protocol servers, and the HTML interface is delivered to the host as a UI resource. That resource is rendered inside a secure iframe whose Content Security Policy (CSP) denies by default. Any MCP App that has CSS and JavaScript assets therefore has a choice to make.

**Option 1: bundle the assets into the HTML.** Pick this for convenience, when one self-contained file suits the app. Vite with `vite-plugin-singlefile` combines the UI and its assets into a single HTML file:

```typescript
// vite.config.ts
import { defineConfig } from "vite";
import { viteSingleFile } from "vite-plugin-singlefile";

export default defineConfig({
  plugins: [viteSingleFile()],
  build: {
    outDir: "dist",
    rollupOptions: {
      input: "mcp-app.html",
    },
  },
});
```

The TypeScript server then has one file to return. `registerAppResource`, imported with `RESOURCE_MIME_TYPE` from `@modelcontextprotocol/ext-apps/server`, serves it when the host requests the UI resource. Here `server` is the `McpServer` and `resourceUri` is the app's `ui://` address:

```typescript
registerAppResource(
  server,
  resourceUri,
  resourceUri,
  { mimeType: RESOURCE_MIME_TYPE },
  async () => {
    const html = await fs.readFile(
      path.join(import.meta.dirname, "dist", "mcp-app.html"),
      "utf-8",
    );
    return {
      contents: [
        { uri: resourceUri, mimeType: RESOURCE_MIME_TYPE, text: html },
      ],
    };
  },
);
```

**Option 2: configure CSP.** Pick this when your team already uses another bundler, or when you want to serve unbundled files. MCP Apps do not require Vite or its single-file plugin: any bundler works, and so do unbundled files, provided that CSP is configured.

| Situation | Choice |
| - | - |
| You want one HTML file with the assets inside | Vite with `vite-plugin-singlefile`, or a tool like it |
| You want to use a different bundler | Allowed if you configure CSP |
| You want to serve unbundled files | Allowed if you configure CSP |